**New secret in hand. What tells Terraform to actually push it to Anthropic?** *Short version please. Anthropic Terraform provider, vault credential, `token_wo`.*

Change `token_wo_version`.

`token_wo` is a write-only argument, meaning that Terraform sends its value to the API without keeping a copy in state or plans. Every write-only argument in the provider comes with a companion whose name ends in `_wo_version`, and for `token_wo` that companion is `token_wo_version`. A change to the companion is what makes the provider send the new value.

So after rotating a secret, supply the new value to `token_wo`, give `token_wo_version` a different value than it had, and apply. Any other write-only argument works the same way with its own `_wo_version` partner.